**Containing token use when Claude does agentic work**

Agentic work can consume more tokens than a short chat, depending on the task, and Claude Enterprise admins have controls for managing that usage. A cap can be placed on a single member, a group, or the whole organization through spend limits, while a pooled group budget lets a group share one monthly amount. These existing controls and usage-based pricing continue to apply in the unified Claude experience, the combined Chat and Cowork product.